Cost per task can be shown when the original Tamberwick Home support agent is compared with its single-loop version, provided the user supplies the prices of their own model. Those prices are expressed in dollars per million tokens. In the runbook for the support-desk example of the anthropics/single-agent-loop-kit repository, they are passed through the `--price-in` and `--price-out` options, added to the baseline-versus-single comparison that ends with this command:

```bash
python3 ../../skill/scripts/compare.py .claude/hillclimb/support-desk baseline single
```